**Q: Anthropic's own cache benchmarks edited the system prompt mid-conversation and the calls went through. Can I count on that in production?**

Don't rely on it. On the Claude API, a conversation that sends an earlier thinking block back is subject to prefix checks on thinking blocks, and a system prompt edit can get a 400 error on Claude Fable 5.1, Claude Opus 5.5, Claude Sonnet 5.5, and Claude Haiku 5.5. The October 2026 cache tests did send an earlier thinking block with each request, but they left `prefix_mismatch_behavior` unset, and the API let the failing thinking blocks through. That is the reason their system prompt edits were accepted. Those accepted edits also read nothing from the prompt cache and rewrote all 101,000 tokens.